Two events clear the per-turn context readings behind the chart above the Claude Code prompt: the start of a session and a reload of the plugin. After either one, the chart of recent turns builds up again from new readings. The plugin in question is Token Weather, a mod in anthropics/claude-code-playground, and its README records this reset among its notes and limitations.